**Tearing down is allowed, setting up is not: a comparison**

Code in a `limited` cloud sandbox on Claude Managed Agents (beta, header `managed-agents-2026-04-01`) meets an uneven rule when it calls the Claude API with a key from the session's organization. Many calls that inspect or remove resources are unaffected, while calls that create or change resources are rejected.

**Unaffected with the session's organization's key**
- Reading or archiving agents, sessions, environments or deployments
- Deleting sessions or environments
- Reading or deleting session resources
- Reading, archiving or deleting vaults or vault credentials

**Rejected with 400, in stages from December 14, 2026**
- Creating or updating agents, sessions, environments or deployments
- Sending session events
- Running or unpausing a deployment
- Adding a file to a session, or rotating a repository's token
- Redeeming a fallback credit, which some Messages API requests do

A different organization's key doesn't avoid the second list. It gets 400 or 403 on those calls.

Memory breaks the pattern, because removal is blocked there too. Deleting a memory store or a memory, archiving a store, and redacting a memory version already return 403 with any organization's key, as do creates and updates.

The imbalance matters most for routines that remove something and then recreate it. A nightly job could delete an environment successfully and then get 400 when it builds the new one. With vaults the loss is permanent: an archived or deleted credential, or each credential in an archived or deleted vault, can't be used again, and creating a replacement from the sandbox can fail with any key. Run both halves of that replacement from your own machine, CI or servers.